The **Compliance API** and **Analytics API** settings in Claude for Government control which read choices are available for a new admin API key, the read-only credential that scripts use. In the organization admin portal, Owners, Primary Owners, and tenant administrators can select **Compliance activity feed** when the **Compliance API** setting is on. They can select **Usage and cost reports** when the **Analytics API** setting is on.